About three hours is the time a researcher should set aside to work through all 40 lessons of Claude Academy's program for life scientists. Anyone hoping for a credential at the end should know that no completion badge is awarded. The course with this length and format is AI Fluency for Scientists, which is currently in beta.